**Q: Already in a worktree session in Claude Code. Can Claude spin up another worktree from there?**

Not with the `EnterWorktree` tool. From within a worktree session, the tool offers only its `path` form, which switches into an existing worktree, so creating a new one isn't available. The worktree that `path` names must also be under `.claude/worktrees/` of the session's repository.

A subagent whose working directory is pinned, for example one configured with `isolation: worktree`, follows the same rule: it can only use `path`, and only for a target under `.claude/worktrees/`. If you want Claude to move between worktrees mid-session, make sure the ones it needs already exist in that directory.